**Q: Do I need two federation rules for an MCP tunnel Helm install, one for setup and another for the nightly cert renewal?**

One rule is enough. In the Anthropic Helm chart for MCP tunnels (research preview on Claude Platform), the daily certificate-renewal CronJob does run under its own ServiceAccount, separate from the setup component's and likewise named from the Helm `fullname`. It never calls the Tunnels API, though. The CronJob renews the server certificate locally, and the only permissions it needs are Kubernetes RBAC, which the chart grants.

Your Workload Identity Federation rule therefore has to cover only the setup component's ServiceAccount, which is `mcp-tunnel-setup` for release `mcp-tunnel` in namespace `mcp-tunnel`.